**Setting tool approval for a server that only a plugin provides**

Some MCP servers in Claude Desktop on 3P (third-party) are plugin-only, yet an administrator may still want to allow, ask about or block their tools. The way to do that is to add an entry to the `managedMcpServers` key, give it a `toolPolicy`, and set its transport to `policy-only`:

```json
{
  "managedMcpServers": [
    {
      "name": "example-plugin-server",
      "transport": "policy-only",
      "toolPolicy": { "read_*": "ask" }
    }
  ]
}
```